After wrapping every specialist bot so the main agent could call it, a startup CTO expected the slowness and dropped details to vanish, and they haven't. Anthropic's October 22, 2026 article on folding subagents into the main agent loop says that calling subagents as tools is a good first step that still leaves some failure modes in place. It lists three. Each specialist keeps its own prompt, context, owner team, and evals. Each call still returns a lossy summary. And every call runs a nested model loop, which adds latency. The CTO's symptoms match the second and third items. Anthropic's next stage is folding subagents into the main agent by turning their prompts into skills and their API calls into MCP tools, then comparing evals with and without each subagent.